While debugging a real estate brochure generator, a developer prints the block types in a Claude Messages API response. She asked for a PDF, sees a block named `bash_code_execution_tool_result`, and is unsure why Bash is involved.

Her request uses the pre-built PDF Agent Skill, packaged expertise that depends on the code execution tool. That tool runs a Skill's code through its Bash sub-tool, and so the results carry Bash names. With current tool versions such as `code_execution_20260521`, the nesting is:

- The `bash_code_execution_tool_result` block appears in `response.content`.
- Its `content` is checked for the type `bash_code_execution_result`.
- Inside that result's `content`, generated files appear as `bash_code_execution_output` items.

Each output item has a `file_id`. That ID is what she passes to the Files API to download the brochure, so the Bash block is the right place to look.